**Making effort settings apply to a model listed by ARN**

For `maxEffort` and `defaultModelEffort` to apply to a model that Claude Desktop on 3P, the app's third-party inference deployment, lists by Amazon Bedrock ARN, the administrator should state which Claude model sits behind that ARN. Doing so has a second effect: sessions running on the ARN assume that model's context window. For a provisioned-throughput or application-inference-profile ARN in the `inferenceModels` list, the setting that names the underlying model is `behavesAs`.